# Five wrong assumptions about web limits on self-hosted Claude Managed Agents

Agents on a self-hosted Claude Managed Agents server can search with `web_search` and read pages with `web_fetch`. These assumptions about restricting them don't hold.

**"The sandbox has no outbound network, so agents can't reach the web."**
The web tools don't run in the sandbox. The inference provider performs every search and fetch, and a sandbox's network rules have no effect on them.

**"Adding a domain list now is harmless, because web tools are still off."**
Three server-wide settings limit every agent: `web_tools.allowed_domains`, `web_tools.blocked_domains` and `web_tools.max_content_tokens`. Adding any one of them and applying the change also turns the web tools on.

**"An allowlist can be trimmed with a blocklist."**
The two can't be combined. Pick `web_tools.allowed_domains`, which confines agents to the listed domains and their subdomains, or `web_tools.blocked_domains`, which blocks the listed domains.

**"With a short allowlist, search queries go nowhere else."**
Domain lists place no limit on queries. Each query is still sent to the search service.

**"An agent can fetch any URL that it has seen."**
The origin of the URL matters. It has to come from a user message, a custom tool result, a search result or a page that was fetched. A URL found only in a system prompt, a file or an MCP tool result doesn't qualify until it is sent in a user message.